`client.messages.create` is called twice, with identical arguments, in the manual Python SDK loop for parallel tool calls on the Claude API. `ANTHROPIC_API_KEY` must be set in the environment. Between the calls, the code builds `tool_results`, one `tool_result` block per tool call, and adds Claude's turn plus one user message holding every result.

```python
client = Anthropic()
response = client.messages.create(
    model="claude-opus-5-6", max_tokens=1024, messages=messages, tools=tools
)
# build tool_results here
messages.extend([
    {"role": "assistant", "content": response.content},
    {"role": "user", "content": tool_results},
])
final_response = client.messages.create(
    model="claude-opus-5-6", max_tokens=1024, messages=messages, tools=tools
)
```